Thinking, text and the tool use request all land in the same billing category when Claude produces them through the Claude API: output tokens. Context window space is measured more broadly, taking in the inputs too, such as the tools configuration, the user message and, one turn later, the `tool_result`. Nothing is exempt from the window on either the tool request turn or the tool result turn. This is how token calculation works for those two turns when thinking is combined with tool use.